# Choosing a cloud provider for Claude Code in GitLab pipelines

An organization that wants Claude Code GitLab CI/CD (beta) to run entirely on its own cloud infrastructure has two options: Amazon Bedrock and Google Cloud's Agent Platform. The developer experience is the same on both, so the choice depends on which cloud the team uses and which prerequisites it can meet. Both options rely on OIDC, where the cloud trusts a token that GitLab issues to the job.

**Amazon Bedrock fits a team that can provide:**

- An AWS account with Amazon Bedrock access to the Claude models it wants.
- GitLab registered in AWS IAM as an OIDC identity provider.
- An IAM role with Amazon Bedrock permissions and a trust policy limited to the GitLab project and refs.
- Two CI/CD variables: `AWS_ROLE_TO_ASSUME`, which holds the role's ARN, and `AWS_REGION`, which names the Amazon Bedrock region, such as `us-west-2`.

**Google Cloud's Agent Platform fits a team that can provide:**

- A Google Cloud project in which Google Cloud's Agent Platform API is enabled.
- Workload Identity Federation in that project, configured to trust GitLab OIDC.
- A dedicated service account that carries only the Agent Platform roles it needs.
- CI/CD variables that include `GCP_WORKLOAD_IDENTITY_PROVIDER`, `GCP_SERVICE_ACCOUNT` (the account's email) and `GCP_PROJECT_ID`.

The identity that the job uses differs between the two. On AWS the job assumes an IAM role, while on Google Cloud it impersonates a service account. A team with no need for either cloud can use the Claude API and store `ANTHROPIC_API_KEY` as a masked CI/CD variable.